# Worked example: a scripted Claude Code run with a chosen storage directory

A team runs Claude Code in non-interactive mode (the `-p` flag) on a server, with one configuration directory per tenant. The job uses subagents, which keep working in the background after the final turn.

```bash
export CLAUDE_CODE_PRINT_BG_WAIT_CEILING_MS="1800000"
export CLAUDE_CODE_PROMPT_CACHE_TTL="1h"
CLAUDE_CONFIG_DIR=/srv/tenant-a CLAUDE_CODE_PROJECT_DIR_NAME=work claude -p "Summarize the failing tests"
```

**Where the files land.** Claude Code normally derives the directory name under `projects/` from the working directory path. With `CLAUDE_CODE_PROJECT_DIR_NAME=work` and `CLAUDE_CONFIG_DIR=/srv/tenant-a`, the transcripts and auto memory of this session go to `/srv/tenant-a/projects/work/`. The name variable needs v2.1.234 or later and does nothing if `CLAUDE_CONFIG_DIR` is unset. It appears on the command line because Claude Code reads it only from the environment that starts `claude`, never from a settings file `env` block.

**How long the run waits.** After the final `-p` turn, Claude Code idles while background work such as subagents and workflows finishes. `CLAUDE_CODE_PRINT_BG_WAIT_CEILING_MS` (v2.1.182 or later) caps that idle wait in milliseconds. The default, `600000`, is 10 minutes, and the script raises it to 30. Each time Claude takes a turn to handle a background result, the idle wait starts over, so the number doesn't bound the whole run. A value of `0` waits indefinitely.

**How long the prompt cache lives.** `CLAUDE_CODE_PROMPT_CACHE_TTL` (v2.1.242 or later) picks the cache's time to live for the main conversation, which includes `-p` turns along with interactive turns, SDK turns and the helpers that run inline with them. Only `5m` and `1h` are accepted. Choosing `1h` has a price, since the API bills 1-hour cache writes at a higher rate.